When is an AI tool good enough to hand to frontline staff? A service director setting a go-live bar for her own team looks for an example measured by the people who would use it. Anthropic's case study on SK Telecom (SKT) gives one. For SKT's Claude-powered solutions, built on Claude in Amazon Bedrock, agent evaluation scores rose from 3.3 to the mid-4s. According to the case study, that level met SKT's rigorous standards for service deployment, and the solutions greatly improved agent wellbeing and service quality. The director should report the endpoint as the case study does, as the mid-4s, without inventing a precise decimal. The threshold being met was SKT's own standard for putting a service into operation.